**The SEP-2243 header validation error response**

The `HeaderMismatch` response in SEP-2243, a Model Context Protocol proposal created 2026-02-04, is a JSON-RPC 2.0 error object that an MCP server sends when HTTP headers fail validation on the Streamable HTTP transport. Its `error.code` is `-32001`, and its `error.message` describes the disagreement:

```json
{
  "jsonrpc": "2.0",
  "id": 1,
  "error": {
    "code": -32001,
    "message": "Header mismatch: Mcp-Name header value 'foo' does not match body value 'bar'"
  }
}
```

SEP-2243 is a Final, historical record, and the current MCP specification takes precedence over it.